**Annotated glossary: the public types of Claude for Foundation Models**

**Claude for Foundation Models.** A beta Swift package, hosted at `https://github.com/anthropics/ClaudeForFoundationModels`, through which apps on Apple platforms use Claude as a server-side language model inside Apple's Foundation Models framework.

**Public surface.** The package exposes its conformance as a Foundation Models provider, along with types that configure the provider and report on it. Examples are `ClaudeLanguageModel`, `ClaudeModel`, `AuthMode`, `ClaudeServerTool` and `ClaudeServerToolActivity`. A general-purpose Messages API client is not part of it; developers who want to call the Messages API directly from another language use the Client SDKs.

**`ClaudeLanguageModel`.** The value passed to a `LanguageModelSession`. Its initializer takes these parameters:

| Parameter | Notes |
|---|---|
| `name` | The `ClaudeModel` to use |
| `auth` | The credential |
| `baseURL` | Defaults to `https://api.anthropic.com` |
| `timeout` | Also accepted by the initializer |
| `serverTools` | Concerns server-side tools |

**`ClaudeModel`.** The type of a model identifier. There are two ways to obtain one. The first is a constant compiled into the package:

```swift
ClaudeLanguageModel(name: .opus5_5, auth: auth)
```

The second applies when the package has no constant for a model ID. The developer constructs the value and states its capabilities explicitly:

```swift
let model = ClaudeModel(
  id: "claude-experimental-x",
  capabilities: .init(samplingParams: false, effortLevels: [.low, .high])
)
ClaudeLanguageModel(name: model, auth: auth)
```

**Capabilities.** The declaration of what a model accepts, covering sampling parameters, effort levels, adaptive thinking, structured output and image input. The package consults it to decide which request fields to send, since a field that the model rejects causes a hard error.